**My request with web search enabled works fine on Claude's Messages API, but the same payload gives `invalid_request_error` when I count tokens. I thought both endpoints accepted identical input. Bug?**

That behavior is expected. The Claude token counting endpoint (`messages/count_tokens`) accepts nearly everything the Messages API does, but most server tools are an exception. Web search, web fetch, code execution and tool search are all server tools, and including any of them produces an `invalid_request_error`.

Two kinds of tools can be counted: client tools, which you define with a name, description and input schema, and the advisor tool, the single server tool the endpoint allows. For a request using any other server tool, read the tokens used from the `usage` object of the Messages API response.